Somewhere between 1,500 and 2,000 words is the ideal size for the body of a plugin skill's main file, and it should stay below 3,000. An author whose material runs longer moves the detailed parts to the `references/` folder inside the skill directory. This guidance on `SKILL.md` length comes from `component-schemas.md`, a reference of Anthropic's create-cowork-plugin skill in anthropics/knowledge-work-plugins.